A shop selling murder-mystery dinner kits generates plots on demand, and once in a while a host gets no plot because Claude declined the request. The developer would like a second model to try, and is deciding where that logic should live.

On the Claude API, a declined request is a successful response whose `stop_reason` is `refusal`, not an HTTP error. The recommended handling is to read `stop_details` and retry on a fallback model, meaning another model that receives the refused request.

That retry can happen in either of two places. It can run server-side, or it can run in the developer's client, where the shop's own code notices `refusal` and sends the request to the fallback model. Both are available, so the developer picks the one that suits the app. Requests that enable Resumable Messages (beta) follow that feature's steps for `refusal` instead.